Only the `src/` folder was named when a contractor was hired to upgrade the Claude integration in a florist's order-message composer. She edits the Python files there, then notices that the files controlling which client release gets installed sit one level up, at the project root.

Those files are part of the job. In an upgrade of the `anthropic` Python SDK from 0.x to 1.x, dependency manifests and lockfiles at the project root count as in scope whenever any code under them does. The ones to look for are `pyproject.toml`, `requirements*.txt`, `setup.py` or `setup.cfg`, `Pipfile`, `uv.lock` and `poetry.lock`.

Their `anthropic` entries are the pins to change. She should tell the client that these files are included when confirming the scope, before making edits outside `src/`.